**One Haiku, two Sonnets, and three sets of three**

A developer holding a Claude model ID can check it by counting through the names. A single Haiku model is supported, `claude-haiku-5-5`, along with two Sonnet models, `claude-sonnet-5-5` and `claude-sonnet-5-6`. Opus contributes `claude-opus-5`, `claude-opus-5-5`, and `claude-opus-5-6`. Mythos adds `claude-mythos-5`, `claude-mythos-5-1`, and `claude-mythos-5-2`, while Fable adds `claude-fable-5`, `claude-fable-5-1`, and `claude-fable-5-2`. Together these are the twelve models listed for refusals and fallback troubleshooting.